Section 10.3 of the clinical-trial-protocol skill in Anthropic's anthropics/life-sciences repository covers HIPAA compliance for US studies. Participants sign a HIPAA Authorization for the use and disclosure of Protected Health Information (PHI). It covers use of PHI for research, disclosure to the sponsor, disclosure to regulatory authorities and disclosure for safety reporting. The authorization specifies the types of PHI, who may use or disclose it, the purpose, the expiration (or a statement of no expiration) and the right to revoke.